**A set amount of reasoning, a flexible amount, or none**

Before answering, Claude can work through a problem in thinking blocks. Leaving it to Claude, request by request, to judge whether and how much to think is adaptive thinking. Fixing the amount yourself on every request, through `budget_tokens`, is the manual mode named extended thinking. Getting an answer with no up-front thinking is called turning off thinking, and Claude Platform offers it only for models that permit it.